**Telling users that a skill was shadowed**

Users need to know when one of their skills has been hidden by another with an identical name, so an agent that implements Agent Skills should write a warning to its log at each name collision. Choosing the winner is flexible when both skills sit in one scope, such as two `code-review` skills found under the cross-client `<project>/.agents/skills/` path and the client's own `<project>/.<your-client>/skills/` path. The agent may keep the one it found first or the one it found last, but it has to stick to that choice. This case is called a collision within the same scope.